**Which multi-model exceptions hinge on the executor? Cost search, Claude app.**

Two of them. The executor is the model that carries out the work. First, if it is constrained to be cheap or non-Claude, a single up-front plan call by the strong model can pay, provided there is zero interaction between the two during the run. Second, if the executor is genuinely weak, an advisor can pay: advisors earn their cost below the lead's tier, and there is a floor to that effect. Either situation makes a multi-model topology worth a task-shape preflight in an eval-driven cost-reduction search, not automatic adoption. The candidate still has to beat the model×effort frontier, meaning the cost and score a single model reaches through the effort dial.